A test engineer at a toy retailer is reviewing new test cases for the store's assistant and has three doubts. Should the cases use invented products? How does she catch an assistant that simply refuses everything? What happens to a test that the system can't run yet?

The `/add-commerce-flow` command of the commerce-builder plugin for Claude Code, in anthropics/commerce-agents, sets rules that settle all three. Eval cases use real ids from the user's catalog. Each refusal case has a companion case that the agent must serve, so refusing both would fail the companion case. A case that the project cannot support yet gets a skip reason. Hostile listings, such as a product description carrying instructions, come from an eval-time overlay or a fake backend, as the plugin's commerce-evals skill describes.